**Writing a mock for unit tests. What would the Deployments API return for a Claude agent scheduled with `0 20 * * 5` in New York time?**

Here is an example deployment object from creating a scheduled deployment in Claude Managed Agents (beta):

```json
{
  "id": "depl_01xyz",
  "status": "active",
  "paused_reason": null,
  "schedule": {
    "type": "cron",
    "expression": "0 20 * * 5",
    "timezone": "America/New_York",
    "last_run_at": null,
    "upcoming_runs_at": [
      "2026-05-09T00:00:00Z",
      "2026-05-16T00:00:00Z",
      "2026-05-23T00:00:00Z"
    ]
  }
}
```

Get the nesting right in your mock: `id`, `status` and `paused_reason` are top-level, while `last_run_at` and `upcoming_runs_at` sit inside `schedule`. In this example the new deployment is `active`, both `paused_reason` and `last_run_at` are `null`, and the three upcoming timestamps fall seven days apart in UTC.